**Keeping a Claude Managed Agents agent off the web**

Some agents should work only from the material handed to them. A lesson writer on a curriculum team, for example, should build on a researcher's vetted findings and not on whatever a fresh search returns. In Claude Managed Agents, a beta that uses the `managed-agents-2026-04-01` header, you still give such an agent the toolset but mark its two web tools as disabled. The value below goes in the `tools` argument of the Python SDK's `client.beta.agents.create`:

```python
tools=[
    {
        "type": "agent_toolset_20260401",
        "configs": [
            {"name": "web_search", "enabled": False},
            {"name": "web_fetch", "enabled": False},
        ],
    }
]
```